Petra runs the office of a small building firm, and her supplier documents move through approvals in wflow.com. She already works with Claude and wonders whether it can take on some of that approval work too.

The Wflow plugin, listed in the Claude marketplace, is made for this. It gives Claude agent skills (packaged abilities for specific tasks) covering wflow.com document approval workflows. There is one condition she has to meet: the plugin requires the wflow MCP server, the service through which Claude reaches wflow.com. The plugin's Wflow connection goes to `mcp.wflow.com`. Petra finds the Wflow listing in the marketplace and chooses "Add to Claude", keeping in mind that the skills depend on that MCP server to act in wflow.com.